CMEK key actions differ in whether they can be reversed. CMEK means customer-managed encryption keys, where Claude points to a key in your key management service (KMS).

- Disabling the key or revoking Anthropic's access: reversible, but failed requests aren't retried and retention periods aren't paused.
- Rotating material within the same key: nothing to undo.
- Attaching the key: permanent.
- Deleting the key's record in Claude: permanent.
- Deleting the key in the KMS: Anthropic can't undo it.